Dmitri, a backend developer, moves between a Mac at home and a Windows laptop at work. On Windows, the same Backspace habit in Claude Code sometimes removes more than he meant, and he wonders why the two machines disagree.

The difference lies in how Claude Code interprets `^H`, a signal that some terminals send for Backspace. On Windows, Claude Code treats a Backspace that arrives as `^H` as Ctrl+Backspace, and Ctrl+Backspace deletes the previous word. Two cases are exempt from that reading: when the environment variable `TERM_PROGRAM` is `mintty`, and when `TERM` is `cygwin`. On macOS and Linux, Claude Code takes `^H` as an ordinary Backspace.

If his work terminal sends `^H` for plain Backspace and neither exception applies, Dmitri can set `CLAUDE_CODE_BS_AS_CTRL_BACKSPACE=0`, after which each press erases a single character.